**`claude-lock.json`**

`claude-lock.json` is the lockfile written by `ant apply`, the `ant` CLI command (version 1.30.0 onward) that creates and updates Claude Platform agents, environments, skills, memory stores, and deployments from files in a repository. Commit it. With the lockfile in the repository, later runs of `ant apply` update the same resources instead of creating new ones, and this holds whether the run happens on your own machine or in CI.